One Claude for Government sign-in failure cannot be fixed from Claude Desktop or from the administrator portal, and it has to go to the agency's identity team. The cause is a Conditional Access policy that blocks the user's sign-in. Administrators can recognize this case by where the process halts: the user is left at a Microsoft page titled **You cannot access this right now**.